**Glossary for administering a Keycloak realm that trusts self-hosted Claude Managed Agents**

**Workload authorization grant.** A grant that a self-hosted Claude Managed Agents deployment signs and that an authorization server accepts before it issues a token for an MCP server. Keycloak can be that authorization server.

**Unchecked values.** Keycloak doesn't check `typ`, `agent_id`, or `resource` in these grants. The realm's setup steps compensate for the three gaps, so none may be skipped. The realm isn't ready for use until the tests for accepting grants have been run, including those that belong to the deployment's operator.

**Scope test.** One of the operator's tests. Against Keycloak, the operator adds the scope `roles`, and the correct result is `invalid_scope`.

**`jwt-claim-enforcer`.** The executor in a client profile that requires the claim `platform`, which only grants carry, and limits it to `managed_agents`. To prove that it works, swap its claim name for one that grants lack, such as `platform_test`, and have the test agent call a tool. The session's deployment log must record an `answer` of `invalid_request`. This change can stop any agent, so undo it afterward and confirm that the same call works again.

**Clock difference.** The gap between the time on Keycloak and the time on the deployment's servers, which must stay under 30 seconds. It's a possible cause when a call that must work is answered with `invalid_client` or `invalid_grant`.

**Introspection.** An optional arrangement in which the MCP server asks Keycloak about a token through a second client. It matters when an agent must stop. The administrator disables every user that the operator names, but a token issued earlier can remain usable for 5 more minutes unless the MCP server introspects it each time.